A grocery chain caches which plugins its employees can use and refreshes an entry whenever an event mentions that plugin. After an administrator changes the default for a whole marketplace, the cache is stale for dozens of plugins.

This follows from how Claude Enterprise records the change. A marketplace's default installation setting is inherited by plugins, and changing it alters the organization-wide value of every plugin that inherits it. The Compliance API Activity Feed nevertheless records a single `marketplace_updated` event and no per-plugin events.

The cache should treat `marketplace_updated` as a signal to refresh that marketplace's plugins. Through the Plugins API, `GET /v1/organizations/plugin_marketplaces/{marketplace_id}` looks up the marketplace, and `GET /v1/organizations/plugins/{plugin_id}/installation_settings` reads who can use an organization-owned plugin.